# Reading the warnings at the top of `/context` in Claude Code

The `/context` command in Claude Code breaks down what is consuming the model's context window, meaning the token capacity that the conversation has to fit into. Once usage passes a limit, a warning appears at the top of the output. It comes in two forms, and they report different situations.

The first form appears when the conversation has outgrown the model's context window itself:

```text
Context exceeds the 200k-token limit by 94k tokens — run /compact or /clear to continue.
```

Although the line names two commands, neither is required while auto-compact is on, which is the default. Send your next message as usual. Should that message still fail with `Prompt is too long`, use the recovery steps for that error.

The second form appears when the limit you passed is a compaction window, such as the 200K boundary on 1M-context models:

```text
Context is 94k tokens past the 200k-token compaction window — run /compact to reduce usage.
```

A compaction window can be set lower than the model's context window. Requests beyond it can therefore still succeed, which is why this wording speaks of reducing usage.

One setting changes the advice in both lines. If you have set `DISABLE_COMPACT`, each form names `/clear` instead of `/compact`.

These warnings depend on the installed version. Before v2.1.216, `/context` displayed usage above 100% and offered no warning line to explain the figure or the way to recover.